Rafael is building a service that extracts fields from supplier emails with Opus 5.6 and passes them to an inventory system. The downstream code expects a fixed shape, and a reply that doesn't match it breaks the import. He wants Claude Code to write the integration with that failure handled.

The fit is the `/claude-api` skill in Claude Code and its guidance on structured outputs, where a model's output is meant to follow a schema that you define. Claude Code 2.1.359, released on January 5, 2027, improved that guidance: code for Opus 5.6 and Sonnet 5.6 retries when the output doesn't match the schema. When Rafael uses `/claude-api` to write his extraction code for Opus 5.6, the guidance calls for that retry. The release named those two models for the change.